Developers at Lena's game studio sign in to the organization from their terminals and have been using their own Azure credentials for model requests. She manages the Microsoft Foundry configuration for Claude Desktop on 3P from the Enterprise Admin Console, and the team is about to update its command-line tool.

She should act before the update. When this configuration is managed from the Enterprise Admin Console and developers sign in to the organization from Claude Code in the terminal, Claude Code 2.1.345 and later also signs them in with Entra ID. The exception is when `inferenceFoundryAuthFlow` is `broker` and browser sign-in hasn't been allowed.

Where Claude Code signs developers in, their own Azure credentials and Microsoft Foundry keys don't sign model requests. Lena therefore prepares in-app sign-in to the cloud provider before her developers move to 2.1.345 or later.